**Q: `claude --continue` quit with "Your most recent conversation is running in the background". What now?**

That message means your most recent conversation is one you moved to the background and it is still running there. `claude --continue` doesn't open a background session that is still running, so Claude Code exits with `Your most recent conversation is running in the background` and that session's ID.

You have two ways forward:

- Attach to the running session from `claude agents`.
- Run `claude --resume` to pick a different session.

A background session that has finished is handled differently: `claude --continue` opens it. Opening finished background sessions this way requires Claude Code v2.1.257 or later.